Enterprise Frontier Safeguards has an onboarding process of its own for customers who apply to Anthropic. When a Claude Platform vendor's customer (an end customer) wants it along with zero data retention (ZDR), the vendor follows that onboarding for Enterprise Frontier Safeguards and the end-customer application path for ZDR. Two kinds of vendor also take a different route from the standard ZDR path and should read the guidance for their case first: those using a cloud platform, and those whose end users can't direct or prompt the model.